A repository can switch off automatic Remote Control connections for Claude Code terminal sessions, but it can't switch them on. Turning auto-connect off for one repository works even against an administrator's managed `true`, while a checked-in attempt to enable it for all contributors has no effect. This asymmetry applies to `.claude/settings.json` (project settings) and `.claude/settings.local.json` (local settings), and the key involved is `remoteControlAtStartup`. Put `"remoteControlAtStartup": false` in either file to opt the repository out. To opt yourself in, use `/config` or `~/.claude/settings.json`, since `true` at the project level is disregarded.